**What command tells me when the self-hosted Agent Proxy's new pods are rolled out in Kubernetes?**

Use `kubectl rollout status` against the proxy's Deployment, from a shell that has access to the cluster:

```bash
kubectl --context '<context>' -n agent-proxy rollout status deployment/agent-proxy
```

Replace `<context>` with your cluster context. The command shows `agent-proxy` as both the namespace and the Deployment name, so change those to your own values if they differ. Run it after each change to the Deployment and wait for its success message before checking the proxy, because old pods can still answer requests with their old settings until the rollout ends.